**Q: We bound a credential for the same host at both the workspace and the channel level. I figured Claude Tag tries the channel's first and then falls back to the workspace's. Right?**

Only the first half is right. When Claude Tag (Claude working in Slack channels, on Team and Enterprise plans) decides which credential acts on a host, it uses the one from the narrowest scope, which in your case is the channel. It doesn't fall back to a broader scope's credential, so the workspace's won't act as a backup there. Within a single scope, bind one credential per host. Doing so keeps the Claude's access table on the scope's page one-to-one, which makes it easy to read both for admins and in a security review.